Starting a new conversation is worth trying for a Claude user who is deep in a long chat and close to their usage limit, meaning the budget for how much they can use Claude before waiting for a reset. Long chats draw more heavily on that budget once Claude begins summarizing earlier messages to stay within the context window. That summarizing, available with code execution enabled, is automatic context management.